**Q: I run Claude Code on my Max plan. That's a developer tool, so the certifications list in the Anthropic Privacy Center describes my setup, right?**

Not as written. That list (HIPAA-ready configuration, ISO 27001:2022, ISO/IEC 42001:2023, SOC 2 Type I & Type II) is stated for Anthropic's commercial products, such as Claude for Work and the Anthropic API.

Max is a consumer product, as are Claude Free and Pro. When an account on one of those plans uses Claude Code, that use is grouped with the consumer products too. Anthropic covers consumer products separately, so look to the consumer information for a Max account running Claude Code.